Claude artifacts, the apps, tools and games that users build in conversation with Claude, can be shared so that anyone can view them. Viewing and getting the full experience are not the same thing, however. For the full experience, Anthropic says a viewer signs in to a Claude account, and that account can be on any plan.